# Reference: old patterns and their replacements in the Claude Agent SDK for TypeScript

Older code for the Claude Agent SDK for TypeScript may contain any of the patterns below. They differ in urgency, because one was removed, two were deprecated and one changed meaning.

| Old pattern | What happened | Use now |
|---|---|---|
| `unstable_v2_createSession`, `unstable_v2_resumeSession`, `unstable_v2_prompt` | Deprecated in 0.2.133, removed in 0.3.142 (breaking) | `query()` |
| `'Skill'` in `allowedTools` | Deprecated in 0.2.133 | `skills` option |
| `updatedMCPToolOutput` | Deprecated in 0.2.121 | `updatedToolOutput` |
| `error === 'rate_limit'` to catch a 529 | Changed in 0.3.150 | Also match `'overloaded'`, or test `error_status === 529` |

The v2 session removal also took away the types `SDKSession` and `SDKSessionOptions`. With `query()`, a conversation of several turns is supplied as an `AsyncIterable<SDKUserMessage>`, while `options.resume` picks up an existing session.

The `skills` option, added in 0.2.120 for parity with the Python SDK, accepts either an array of strings or `'all'`. It determines which Skills load into the main session.

`updatedToolOutput` belongs to `PostToolUseHookSpecificOutput`, the type a `PostToolUse` hook uses for its event-specific output. It replaces tool output for all tools.

The last row concerns the `api_retry` system message. After 0.3.150, that message labels a 529 response `'overloaded'` and keeps `'rate_limit'` for 429 responses only, so an unchanged check no longer matches a 529.